**Listing Message Batches with the Claude API Ruby SDK**

*My worker crashed before it wrote down the ID of the batch it had created. Is there a way in Ruby to go through my Claude Message Batches and see what's there?*

Yes. Call `client.messages.batches.list` and chain `auto_paging_each`, which iterates over the batches and handles paging for you:

```ruby
client.messages.batches.list.auto_paging_each do |batch|
  puts "#{batch.id} #{batch.processing_status}"
end
```

With the ID in hand, you can check the batch with `client.messages.batches.retrieve`, read its output with `results_streaming`, or stop it with `cancel`. If you filter the list by status, use Symbols such as `:ended`, because the Ruby SDK's statuses never equal Strings. For future runs, save `batch.id` right after creation, as a batch can take up to 24 hours.